Six terminal tabs are open on Luis's screen, each with a Claude Code conversation about a different service, and he can't tell them apart. He has been retitling tabs by hand and is tired of thinking up labels.

The `/rename` command in Claude Code covers both chores after two releases. Version 2.1.41 (February 13, 2026) improved `/rename` so that, when called without arguments, it auto-generated a session name from the conversation context. Version 2.1.47 (February 18, 2026) then made `/rename` update the terminal tab title by default. On 2.1.47, Luis types the bare command in each session:

```
/rename
```

Claude Code generates a name from what the conversation has been about, and the tab title changes as well. The automatic name came with 2.1.41, and the default tab title update came with 2.1.47.